Devon is a freelance media buyer with a familiar weekly routine: trim bad search queries, check whether tracking still works, see where money is being wasted, and write up results. He wonders how much of that list Claude has ready-made help for.

The PaidSync plugin in the Claude marketplace, which connects Claude to a user's own ad accounts, includes eleven skills, each aimed at one kind of task:

1. a start-here guide
2. search terms cleanup
3. Meta audit
4. creative fatigue
5. campaign check
6. tracking health
7. waste across channels
8. what needs attention
9. results recap
10. budget pacing
11. competitor ads

Devon's routine lines up with four of them: search terms cleanup, tracking health, waste across channels and results recap.